Without approval from Anthropic to offer it to customers, a company keeps the Enterprise Frontier Safeguards beta on Claude Platform to internal use. Consider an approved company with two organizations, one for employees and one that carries customer traffic. The recording of Anthropic personnel access to covered data follows different rules in the customer-traffic organization alone, and those different rules don't extend to the employee organization. The recording feature in question is Access Transparency.